Promising a manager an update creates a commitment that someone has to remember and then act on. Anthropic says both parts can be handled by Claude Duet, the proactive work agent it took out of research preview on December 10, 2026. The agent records commitments the user has made and may write a draft of the promised update on its own initiative. That draft goes to the user for review.